The Didit MCP server has six case tools in its Claude marketplace listing. Didit is an identity verification and fraud screening plugin, MCP is the Model Context Protocol, and the listing says that users can run investigations across cases. Each of the six tool names begins with `didit_case_`:

```
didit_case_create
didit_case_get
didit_case_list
didit_case_manage
didit_case_search
didit_case_statistics
```